**I'm halfway through a paid Max period and my company's Claude Enterprise domain claim is closing my account. Do I lose that money?**

If you bought your Pro, Max, or Ultra subscription directly from Anthropic, it's canceled automatically when you choose an option for your data or when the deadline passes, and you get a prorated refund for the unused time.

For a Google Play subscription, Anthropic asks Google Play to cancel it and refund the unused time. Check Google Play afterward, and cancel there if the plan is still active. Apple App Store purchases are the exception: Anthropic can't cancel or refund them directly, so you have to cancel those yourself in your Apple ID settings.